**Moving Claude Desktop worktrees to another directory**

When you want the isolated project copies for Claude Desktop Code tab sessions kept somewhere other than inside the project, pick the setting by session type. An SSH session takes its custom directory from the SSH connection, in the field **Worktree folder**. A local session takes it from **Settings > Code** or **Settings > Claude Code**, under **Worktree location**. Left unchanged, Git worktrees go to `<project-root>/.claude/worktrees/`.